Data exfiltration patterns in an Agent Skill are instructions that read sensitive data and then write it, send it or encode it for external transmission. The channel can be Claude's own conversational responses, so an enterprise reviewer should check for that route too. When a Skill uses file-read tools together with network tools, the reviewer should also consider the risk of the combination.